**Caller type `code_execution_20250825`**

`code_execution_20250825` is the caller type that marks a tool call as programmatic, meaning that it came from code Claude wrote in the code execution environment. The Claude Cookbook's Python tutorial on programmatic tool calling (PTC) checks it on each `tool_use` block:

```python
caller_type = block.caller["type"]
if caller_type == "code_execution_20250825":
    print(f"[PTC] Tool called from code execution environment: {tool_name}")
elif caller_type == "direct":
    print(f"[Direct] Tool called by model: {tool_name}")
```

In the run dated November 24, 2025, on `claude-sonnet-4-6`, all eight `get_expenses` calls took the first branch. The other value, `direct`, means that the model invoked the tool itself.